**Q: My SCIM client lists `/Users` in Claude for Government without a `count` and expects everyone in one response. Now it stops at 1,000, and the `groups` field is gone. Did we lose data?**

Both effects come from Claude for Government release 2026.11.12.1 and concern what the responses contain. As a breaking change, that release limited the directory sync (SCIM) `/Users` and `/Groups` lists to at most 1,000 records per request, even when no `count` is sent. A directory larger than that no longer fits in one response, so your client can't treat a single request as the full list. The release also changed `/Users` responses to leave out `groups`. Group membership and group mappings were unaffected by that change.